**Where are the options for the Claude Code extension in VS Code? I just installed it and can't find a preferences screen.**

The Claude Code VS Code extension keeps its options inside VS Code's own Settings editor. Open that editor with `Cmd+,` on a Mac, or with `Ctrl+,` on Windows or Linux. Then type "Claude Code" into the search field, and the extension's settings appear.

Every setting that belongs to the extension has a full name beginning with `claudeCode.`, for example `claudeCode.useTerminal` or `claudeCode.newLook`. If you already know which option you want, searching VS Code's settings for that full name is how you find and change it.